**Q: One session, two workflow runs, plus some ordinary child threads. How do I tell which thread belongs to which run?**

Group on `workflow_run_id`. In Claude Managed Agents (beta), a workflow run executes a program the agent wrote to run many agents, each in its own session thread. A thread created by a run carries that run's `workflow_run_id`, a value that starts with `wrun_`. The `session.thread_created` event announcing the thread carries it too.

Threads that aren't part of a run, and their `session.thread_created` events, have the field set to `null` (`None` in Python, `""` in Go). For a live view, record each thread's run when `session.thread_created` arrives. You can then attribute later thread status events, which name their thread in `session_thread_id`.